**Which headers to configure in a hand-written client**

Tomás is a contractor wiring a small HTTP client for an architecture firm. The client needs to label jobs in the firm's self-hosted environment, and he is filling in its default headers without knowing which values belong there.

The call he needs is Update Work Item, `POST /v1/environments/{environment_id}/work/{work_id}` on the Claude API, which edits the metadata of a work item (a unit of work in a self-hosted environment). It is a beta endpoint. Its example requests carry a beta header alongside a version header:

```bash
-H 'anthropic-version: 2026-10-21' \
-H 'anthropic-beta: managed-agents-2026-04-01'
```

Three headers are listed for the endpoint, each marked optional: `anthropic-version` (a string), `anthropic-beta` (an array of `AnthropicBeta` values) and `anthropic-workspace-id` (a string). Tomás copies the two values above so that his requests match the examples.